**How to authenticate Claude Code without a browser login**

CI pipelines, scripts and similar environments often can't complete an interactive browser login. For these, Claude Code can generate an OAuth token that lasts one year. The token authenticates with your claude.ai account, so you need a plan that includes Claude Code, such as Pro, Max, Ultra, Team, or Enterprise.

**1. Generate the token.** Run this somewhere you can approve access in a browser:

```bash
claude setup-token
```

The browser authorization flow is the same one that `/login` opens. Once you approve access, the token prints to the terminal.

**2. Copy it.** The command doesn't save the token anywhere, so take it from the terminal output yourself.

**3. Set it in the target environment.** Assign the token to the `CLAUDE_CODE_OAUTH_TOKEN` environment variable wherever Claude Code should authenticate.

On macOS, Linux and WSL:

```bash
export CLAUDE_CODE_OAUTH_TOKEN=your-token
```

In Windows PowerShell:

```powershell
$env:CLAUDE_CODE_OAUTH_TOKEN = "your-token"
```

In Windows CMD:

```batch
set CLAUDE_CODE_OAUTH_TOKEN=your-token
```

**4. Check that your task fits the token's limits.** A session that authenticates this way can't establish Remote Control sessions, and it can't fetch claude.ai connectors. MCP servers that you configure locally still work. Bare mode ignores the variable altogether, so a script that passes `--bare` needs `ANTHROPIC_API_KEY` or an `apiKeyHelper` script instead.